**Waiting for an email that won't come**

Aleksander manages spending for a construction firm's Claude apps gateway. He set up an inbox filter to catch employees' pleas for bigger allowances. It stays empty, though an estimator insists that she asked two days ago in Claude Desktop.

The gateway sends no email when someone clicks **Request more**, the button that lets users ask for a higher spend limit in Claude Desktop 20.10192.0 or later. Requests appear in the app. Members of `admin_groups`, a setting in the gateway's configuration, see the number of open requests beside **Apps gateway admin** in Claude Desktop's account menu.

On that page, Aleksander can raise the user's limit, raise the group's budget, or dismiss the request. To handle group budget requests correctly he needs 20.12914.0 or later, since earlier versions present them as requests for the user's own limit.